A logistics company's internal tools team wants its offboarding script to clean up the AI assistant's data in Slack channels, with no administrator clicking through a web page each time a depot closes. The developer first needs to know whether the company can do this from code at all.

The Claude Tag API on Claude Platform fits, because it can delete a Slack channel's settings, sessions, and memory from Claude Tag with one request. Access has a firm condition: the API is available to Claude Enterprise organizations only, so the depot script depends on the company being one. The API is also in beta, and its beta header is `experimental-claude-tag-2026-10-21`. For the Python SDK's removal call, the developer puts an Enterprise Admin API key in the `ANTHROPIC_API_KEY` environment variable.